**Delegation in Claude Cowork**

Claude Cowork is an Anthropic product for handing work to Claude. The unit of delegation is complete, multi-step work, meaning a whole job made of several steps that lead to one result. A person who uses Claude Cowork can give Claude the job as a whole instead of requesting each step separately.

After deciding what to delegate, the user has a second choice, which is how involved to be while the work gets done. Claude Cowork supports two ways of working. In the first, the user works alongside Claude and provides input. In the second, the user lets tasks run on a schedule and turns to other priorities. The two differ in where the user's attention goes: toward the task in the first case, and toward something else in the second.

The scheduled way of working includes recurring tasks. A recurring task is one that repeats, and in Claude Cowork it runs automatically on the schedule that the user prefers. The user sets up the task and chooses the timing, and the runs then happen without the user starting each one.

These ideas answer separate questions. Delegation describes what Claude takes on, which is complete work with multiple steps. The choice between working alongside Claude and scheduling describes how the user takes part. A recurring task describes when the work happens, which is repeatedly and at times the user has picked.